**Organization admin: change rights over MCP tunnels**

Admin is the organization role that can modify MCP tunnels, the Claude Platform research preview feature that routes traffic to MCP servers in a private network. In the Claude Console an admin creates tunnels, archives them, rotates a tunnel's token, and manages its certificates. The developer role is narrower: it opens the **MCP tunnels** page and tunnel details for viewing and permits no changes.